Consultants at an engineering firm label their Claude conversations with a job number, and a developer is building a page that totals spend per job. Her first run shows the job number missing from every single row.

Labels on conversations are chat and session tags, reported as `tags.claude_apps` by the Usage and Cost Analytics API (beta, header `analytics-usage-cost-2026-08-24`). Some `null` rows are normal, but a report in which all rows are `null` calls for three checks.

First, the request has to group by `tags.claude_apps[<key>]`, with the job number tag's key in place of `<key>`. Second, her code has to read the value from `claude_apps`, spelling the key as it's stored, which is the spelling that rows show. Third, the tag has to be allowed on chats and sessions.